`AUTOFILL_FIELD_NOT_FOUND` indicates a template field name mismatch, according to the Canva Connect API reference in the canva-creator skill of Anthropic's small-business plugin. Autofill, an Enterprise feature, populates a brand template's variable fields and creates a new design. To fix the error, the reference directs Claude to fetch the template and re-read its autofill field labels, which are found in `dataset[].label` (for example "Headline" or "ProductName"):

```
GET /brand-templates/{id}
```